Administrator-level access for scheduled runs on self-hosted Claude Managed Agents comes from the credential chosen when the scheduled deployment is created. A person's sign-in limits runs to the default access of the `user` role, so the credential that yields an administrator's access is the server API key. Keep in mind that such runs continue even after that key has been replaced.